An engineering lead at a market research firm must sketch, for a planning meeting, every step between a stored interview recording and a saved transcript.

The Scribe Transcription Pipeline use case in the partner-built Zoom plugin for Claude (anthropics/knowledge-work-plugins) gives a minimal flow for Zoom AI Services Scribe:

```text
input file or storage prefix
  -> generate Build JWT
  -> choose fast mode or batch mode
  -> submit Scribe request
  -> receive transcript JSON or batch job state
  -> persist transcript output
```

The Build JWT is the credential type this flow generates, as opposed to a normal OAuth token. Fast mode is for one short file that needs an immediate response; batch mode is for long recordings or many files. After submission, what comes back is either transcript JSON or the state of a batch job. The lead's sketch ends with persisting the transcript output.